**Does emptying both lists wipe all repo access from a Claude Tag Bundle?**

*I know reads hide some access, like a personal account's repos or a disconnected GitHub organization. Sending `[]` twice should clear that too, right?*

No. Access that the lists don't show survives in the Bundle after you clear both `repositories` and `read_only_repositories` with the Claude Tag API (beta, Claude Enterprise only). To change it, use claude.ai.

There is a single exception. Adding an `owner/*` entry, the write access form covering every repository the GitHub App reaches in a GitHub organization, drops access to repositories there that the App stopped reaching. Adding `acme/*`, for example, removes that unlisted access within `acme`. The other unlisted kinds still need claude.ai.